AI Fluency for Scientists (beta) on Claude Academy is divided into short lessons, each taking 2 to 7 minutes. Most of them are hands-on exercises carried out in Claude. Lesson 15, "Treat the first output as a draft", is one example: it takes 5 minutes and has the learner send prompts to Claude in a course chat and read the replies.